**The `--type binary` mode of the sample size calculator**

`--type binary` is the option that the clinical-trial-protocol skill in Anthropic's anthropics/healthcare repository passes to `scripts/sample_size_calculator.py` when the primary endpoint is a proportion, such as a success or response rate. In this mode `--p1` carries the control group proportion and `--p2` carries the treatment group proportion. The remaining arguments set alpha, power, dropout, the design (superiority or noninferiority) and the output file.

```bash
python scripts/sample_size_calculator.py \
  --type binary \
  --p1 [control proportion] \
  --p2 [treatment proportion] \
  --alpha [user provided or 0.05] \
  --power [user provided or 0.80] \
  --dropout [user provided or 0.15] \
  --design [superiority or noninferiority] \
  --output waypoints/02_sample_size_calculation.json
```